**Giving everyone the same skills in Claude Desktop Code sessions**

An organization that wants a shared set of skills across Claude Desktop's Code tab should first ask where each session executes. A local session runs on the user's own computer, so the skills go there. An SSH session runs on the remote host, so every such host needs them. One installation per machine serves all users of that machine. Skills deployed this way are called enterprise skills.